**The unloaded-comment message ignores role and content**

The unloaded-comment message on claude.ai's Security posture page ("This attestation may have a comment that couldn't be loaded.") shows on every attestation, whether or not it has a comment. Role plays no part, so an Owner might see it as well. Do not clear an attestation in response. The message might remain afterward, and the clear deletes any comment on that attestation irreversibly.